Priya leads a small backend team. A colleague has mentioned a Claude add-on that reviews code for security problems, and before she looks further she wants to know where to find it and which company stands behind it.

The tool her colleague means is Autofix Bot. It is a plugin listed in the Claude marketplace, and its page is at claude.com/marketplace/plugins/autofix-bot. The "Made by" line on that page names DeepSource Corp, so the company to put in her notes as the plugin's maker is DeepSource Corp. The same page describes Autofix Bot as a code review agent and carries a "View source" link labeled "Plugin source". Priya can send her team that address, along with the maker's name, when she proposes that they take a closer look at Autofix Bot.